When an AI impact assessment (AIA) flags a regulatory obligation for a particular system, and the regulation is new or its coverage is uncertain, that obligation has somewhere to go next. In the ai-governance-legal plugin of Anthropic's claude-for-legal repository, such flags pass from the aia-generation skill to the skill that checks a regulation's requirements against the team's existing governance and plans remediation. That receiving skill is reg-gap-analysis.